A correction prompt for `/my-voice`, the personal writing-style skill built in Claude Cowork, can list specific rules and ask Claude to save them along with the edited draft:

```
Update /my-voice with what I just changed in that draft: I never open with "Hope you're well," I use "folks" not "team," I lead with the ask before the context, and I sign off with just my first initial on internal mail. Save those as rules in the skill and add this edited draft to the examples so future drafts match it.
```

The skill gains both explicit rules and a new example.